Snow reports at a ski resort are written by a Python job on Claude Sonnet 5.5, with reasoning switched off so the morning update goes out quickly. After the model name is changed to `claude-sonnet-5-6`, every Messages API call is rejected.

The cause is `thinking={"type": "between_tools"}`, which is how Claude Sonnet 5.5 turns thinking off. Claude Sonnet 5.6 can't run with thinking disabled, so it returns a 400 `invalid_request_error`:

```text
"thinking.type.between_tools" is not supported for this model. Use "thinking.type.adaptive" and to minimize thinking, set "output_config.effort" to "low".
```

The fix is adaptive thinking, where the model determines when and how much to think, at `low` effort:

```python
client.messages.create(
    model="claude-sonnet-5-6",
    max_tokens=20000,
    thinking={"type": "adaptive"},
    output_config={"effort": "low"},
    messages=[{"role": "user", "content": "..."}],
)
```

The job's `max_tokens` rose from 4,096 to 20,000 because thinking uses output tokens, and its response code must handle thinking blocks.